**Q: Our institute gives us Claude through an Enterprise plan. I was going to paste in the regular Anthropic privacy policy link and ask Claude how my data is handled. Same policy for everyone, right?**

No, that link is the wrong document for your plan. Claude Team and Enterprise plans are covered either by Anthropic's Commercial Terms and Data Processing Addendum or by your institution's own agreement.

Ask your administrator which of those applies to you before you start. Then give Claude that document in place of https://www.anthropic.com/legal/privacy and ask your questions, such as how your data is used and stored and whether it is used to train models. Tell Claude to answer from that document only and to cite the exact language, so you can check each quote yourself.